**Q: Hiring data in Draup for Sales: what's covered?**

Three things are covered, according to Draup's listing for the Draup for Sales plugin in the Claude marketplace. Its hiring and workforce category includes an account's job postings, its headcount trends and the skills it is hiring for. A seller researching a company can ask the assistant which skills that company is recruiting or how its headcount has been moving, and the answer comes from Draup's proprietary data. Hiring is one of the six areas named in the listing's summary, alongside priorities, buyers, signals, tech stack and deals.